A stateless MCP server can gather input in the middle of a tool call by ending that call and letting the client start another. First comes the client's `tools/call`. The server answers once, saying the request is incomplete, possibly adding input requests and request state, and the original request is then over. Next the client issues a wholly independent `tools/call` that carries its responses and the returned state, and the server replies with the final result. Model Context Protocol proposal SEP-2322 (Multi Round-Trip Requests, created 2026-02-03) defines this four-step exchange as its workflow for ephemeral tools.